The general guidance for `plugin_name_taken` among the Plugins API error responses on Claude Platform is the fallback when a resent Create a plugin request hits `409 plugin_name_taken` and you cannot claim the plugin. It applies in three cases: the response has no `details.plugin_id`, the plugin named there is not yours, or that plugin's `created_at` is earlier than your first attempt. In any of these cases, do not go on with that plugin.